**Can I pull yesterday's incremental text chunks from a Managed Agents session's history to replay the typing effect?**

No, those chunks were never stored. Claude Managed Agents live previews use two event types: `event_start`, which announces an upcoming event, and `event_delta`, which carries a piece of assistant text. Both exist only on the live Server-Sent Events (SSE) stream. They are not persisted, so `GET /v1/sessions/{id}/events` never returns them, and no thread's event history contains them. What the history gives you is the buffered `agent.message`, the complete and authoritative version of the reply, emitted once the model request that produced it finished. Rebuild a past conversation from those buffered events.